One check in Aisha's test suite keeps turning red, yet the summaries it rejects look fine when she reads them. The Claude Cookbook guide "Summarization with Claude" (August 7, 2024) ran into the same pattern with Promptfoo, an open source LLM evaluation toolkit. Its first step for improvement is to analyze the Promptfoo results for strengths and weaknesses. Doing so showed that the `contains` eval was failing a lot, probably because some documents did not include the information that the XML tags of the summary required. In that case the fault can lie in the test, and the eval should be refined so that it assesses performance accurately. Aisha can open her failing cases, see whether the original documents hold the expected details at all, and adjust the check where they don't.